Did the new ranges land or not? After an update to a Claude organization's IP allowlist through the Admin API (beta), the answer is clear for a refused request: nothing was stored. It is unclear after a timeout, a 503 or an automatic retry, any of which can follow an attempt that went through. Give it a few seconds, then check with `GET /v1/organizations/ip_allowlist` before another try. If the list saw no other edits, sending the already-saved write again has no effect on it.